**The verify step in the Managed Agents tutorial**

The verify step of the Claude Cookbook tutorial on Claude Managed Agents (April 8, 2026) follows one rule: do not take the agent's word that its fix works. A follow-up `user.message` event has the agent re-run every assertion and print the final file. This catches over-fixing or a regression introduced between the last test run inside the loop and the end of the turn. The Python call reuses the existing session.

```python
client.beta.sessions.events.send(
    session_id=session.id,
    events=[{
        "type": "user.message",
        "content": [{
            "type": "text",
            "text": (
                "Re-run every assertion from /mnt/session/uploads/test_calc.py "
                "one more time against your final calc.py with `python3 -c ...` "
                "to confirm they all pass, then cat the final "
                "/mnt/session/outputs/calc.py."
            ),
        }],
    }],
)
```